The dsar-response skill is part of the Privacy Counsel Plugin, named privacy-legal, in Anthropic's GitHub repository anthropics/claude-for-legal. It walks through a Data Subject Access Request (DSAR), or a deletion, portability or correction request, and drafts the reply. The work has four parts: verifying the requester's identity, locating their data system by system, assessing exemptions, and drafting both the acknowledgment letter and the substantive response letter.